Priya maintains a billing service in Azure DevOps and has Claude pull and push branches for her in Claude Desktop tasks. Her company runs Claude Desktop on third-party (3P), and she wonders whether the warning "Claude may stop connecting to some older servers" affects her repository.

It does if her clone uses SSH. The notice is advance warning of a security change, and nothing is broken. As part of that change, Git over SSH will stop working with Azure DevOps and AWS CodeCommit in chats and tasks. This holds for Claude for Government and for 3P, including 3P with the Enterprise Admin Console, where users don't see the notice.

The date to be ready is January 4, 2027, which replaces any other date in the notice or the changelog. Priya should set up HTTPS credentials for Azure DevOps and change each clone's remote to the repository's `https://` URL.